**Stopping session code from editing runner scripts**

On a Claude Code self-hosted runner, session children run under the same UID as the runner. That matters for one directory in particular: the one holding scripts that stand in for stages of the per-session pipeline and carry the runner's privileges when they run. Two measures prevent code inside a session from changing it: baking it into the image, or mounting it read-only. The directory is the lifecycle hooks directory of a self-hosted environment (public beta on Team and Enterprise plans).